# How to archive an MCP tunnel with the Claude Admin API (beta, deprecated)

An MCP tunnel is an object with an Anthropic-assigned hostname through which matching MCP server URLs are routed. The Claude Admin API's Archive Tunnel endpoint retires one with `POST /v1/organizations/tunnels/{tunnel_id}/archive`. The endpoint is in beta and deprecated, so these steps suit existing integrations only.

**1. Confirm the header and scope.** An existing integration keeps working with the `mcp-tunnels-2026-05-19` beta header and the `org:manage_tunnels` scope. That holds only during the migration window, after which the endpoint will be removed.

**2. Check the target.** The `tunnel_id` path parameter is the ID of the tunnel, such as `tnl_01Hx9Kp2RtQvMn3sWbYdLcF8`. Verify it first, because archival is irreversible. One operation archives every certificate on the tunnel that is not yet archived, retires the hostname so that it is never allocated again, and invalidates the tunnel token.

**3. Send the request.** The POST has an empty body, which the `Content-Length: 0` header declares.

```bash
curl https://api.anthropic.com/v1/organizations/tunnels/$TUNNEL_ID/archive \
    -X POST \
    -H 'Content-Length: 0' \
    -H 'anthropic-version: 2026-10-21' \
    -H 'anthropic-beta: mcp-tunnels-2026-05-19' \
    -H "Authorization: Bearer $ANTHROPIC_API_KEY"
```

**4. Read the timestamps.** A 200 response contains the tunnel. Its `archived_at` field is an RFC 3339 datetime string, for example `2024-11-01T23:59:27.427722Z`, that records when the tunnel was archived. The same field is `null` on a tunnel that is not archived. The `created_at` field uses the same format and records when the tunnel was created.